**`CLAUDE_CODE_DISABLE_ALTERNATE_SCREEN`**

`CLAUDE_CODE_DISABLE_ALTERNATE_SCREEN=1` is an environment variable setting that opts Claude Code out of its fullscreen alternate-screen renderer. With the variable set to `1`, the conversation stays in the terminal's native scrollback. It was added in Claude Code 2.1.132, which was released on May 6, 2026.

```bash
export CLAUDE_CODE_DISABLE_ALTERNATE_SCREEN=1
```